**Q: What was Multi Round-Trip Requests in MCP actually trying to achieve?**

MCP proposal SEP-2322 (created 2026-02-03) set out to make one pattern simpler and cheaper: a server-initiated request, such as an elicitation, inside a client-initiated request, such as a tool call. Its target is the common case of an ephemeral tool, one with no accumulated server-side state, in a horizontally scaled, load-balanced deployment. The solution had to work without an SSE stream, without a persistent storage layer and without stateful load balancing. That rules out dependencies between requests: a server must be able to process each request using only the information present in that request. The proposal is Final and kept as a historical record, with the current MCP specification authoritative.